The owner of a crossword app asks why the Claude bill jumped during puzzle-tournament week. The developer's only tool is a home-made counter that adds everything into one number, with no way to slice it.

Claude Platform's Usage and Cost Analytics API fits this question. It has usage endpoints and cost endpoints, and both take dimensions (ways to break results down) and filters (ways to narrow them). The endpoints use a beta header.

Two constraints shape the queries. Date-range and time-bucket limits bound each one, so the developer checks them before asking for a long period. The docs also state how fresh the data is, which tells him how to read the most recent numbers.

The header's exact value, the available dimensions and filters, the limits and the freshness are at `https://platform.claude.com/docs/en/manage-claude/usage-cost-analytics-api.md`.